# Troubleshooting: the `Google Cloud` row in `ant auth status` isn't active

**Applies to:** the `ant` CLI calling Claude Models on Google Cloud (Anthropic managed).

**What you see.** You supplied a project ID and a workspace ID, yet `ant auth status` puts `(active) *` on a different row of its `Credentials` section, such as `Profile (user_oauth) [via active_config]` with an `sk-ant-oat01-` token. The marked row is the credential source that won, and for this platform it should be `Google Cloud`.

**Check 1: did the status command receive your flags?** If you normally pass the IDs as flags, the status command needs them as well:

```bash
ant auth status \
  --google-cloud-project <project-id> \
  --google-cloud-workspace-id <workspace-id>
```

The alternative is to set `ANTHROPIC_GOOGLE_CLOUD_PROJECT` and `ANTHROPIC_GOOGLE_CLOUD_WORKSPACE_ID`, which carry the same two values.

**Check 2: is something else outranking the settings?** Four kinds of setting can take precedence over the Google Cloud ones: an API key, an authentication token, a configuration profile, and Anthropic's federation variables. Leave competing settings unset before you run a command, then look at the status output again.

**Check 3: are you fixing the right credential?** Running `ant auth login` or fetching a Claude Console key isn't part of this setup. The CLI authenticates here with Google Application Default Credentials. Setting those up is the first of four steps, followed by the two IDs, the unset competing settings, and the status confirmation.

**Avoid an automated exit-code test.** `ant auth status` reports what was selected and doesn't perform a health check. Read the `(active)` rows, and don't have a script branch on the command's exit status.